**My Claude Science chat has gotten really long, and I miss the Context usage readout from the old desktop app. Can I still tell how much room is left?**

Yes, once a long chat reaches a certain point. In Claude Science in Claude, wait until Claude summarizes earlier messages in the chat. After that happens, select **Compacted conversation** to see how full the context window is.

This is the alternative to Context usage, the feature you remember from the Claude Science desktop app, which has closed. Note the order of events: the summary of earlier messages comes first, and **Compacted conversation** is what you select afterward.